**Confirming an MCP tunnel picked up a renewed certificate**

Within 2 minutes of writing new `tls.crt` and `tls.key` files to a Claude Enterprise MCP tunnel install, you can tell whether the proxy loaded them. First rule out the exception: Helm pods sitting in `Init` should be deleted to make them restart, and no log check is done for them. Otherwise, read the `mcp-proxy` log on every install and look for `TLS certificate reloaded`.